**Five mistaken beliefs about tool calls with thinking on the Claude Messages API**

A tool loop is the exchange in which Claude asks for a tool, your code supplies the result, and Claude answers. The figures below come from a `get_weather` example on `claude-opus-5-6`.

*"One question means one request."* When Claude calls a tool, the answer takes two. The first returns the call. Your code then builds the second out of that response, and the second returns the answer.

*"The tools only need sending once."* The follow-up request contains the `tools` array again, with the same `model` and `max_tokens`. Everything from the first request is repeated, and the new messages are added after it.

*"A thinking block without text can be filtered out."* The example's first response contains this block:

```json
{ "type": "thinking", "thinking": "", "signature": "EosnCkYICxIMMb3L" }
```

Its text is empty, yet it is still required during tool use. The example returns it exactly as received, with its `signature`, placed before the `tool_use` block that holds the call.

*"The second request is billed only for the new result."* It is billed for the tool, the question, the call and the result. In the example's `usage` objects, `input_tokens` rises from 610 to 720, while `output_tokens` is 74 and then 41.

*"ZDR eligibility has no conditions."* The tool loop with thinking has stable status and is eligible for ZDR (zero data retention), but restrictions apply to Covered Models.